`check_jti` provides replay protection on a Workload Identity Federation issuer, the OIDC identity provider registered for Claude API access. By default, an identity token with a `jti` claim can be exchanged for an Anthropic access token one time only. Disable the setting only as a last resort, when the token source cannot rotate often enough. The change is issuer-wide: every rule on that issuer loses replay protection.